Tomás supervises payables at an engineering group with several subsidiaries. Each month he waits for department heads to confirm what they spent, then watches a colleague wait for a sister company to agree its balances.

The close-management skill in Anthropic's finance plugin lists both as common close bottlenecks. Late accounts payable (AP) accruals, which record goods and services received but not invoiced, have their root cause in waiting for department spend confirmation. The skill's solution is to implement continuous accrual estimation and set cut-off deadlines.

Intercompany delays come from waiting for counterparty confirmation. For these the skill prescribes automating intercompany matching and setting stricter deadlines. In both cases the cause is waiting on someone else's reply, and both solutions include a deadline. The skill assists with workflows without giving financial advice, and qualified financial professionals should review close activities.